**Jamf HR's time savings with Claude**

Jamf's HR department led the company in implemented Claude use cases, with 21 in place and a pipeline of 55 more. Anthropic's case study on Jamf puts the estimated time saved from those 21 use cases alone at about 838 hours per month. The figure covers HR only, because the 15 other departments were still completing their documentation at the time.